Did a person stop this cron job, or did a failure? For a scheduled deployment in Claude Managed Agents (beta header `managed-agents-2026-04-01`), one field answers. A deliberate call to `POST /v1/deployments/{deployment_id}/pause` leaves the value `{"type": "manual"}`. An automatic pause caused by an unrecoverable session-creation error leaves a nested `error.type` copied from the failed deployment run, for example `environment_archived_error`. The field is `paused_reason`, and its value lasts until the deployment is unpaused, which clears it.